**The data retention exemption and the EFS terms**

The data retention exemption lets an organization that already has Legacy zero data retention (Legacy ZDR) use supported Covered Models, the models that require data retention, under Legacy ZDR. On Claude Platform, it doesn't depend on accepting the terms for Enterprise Frontier Safeguards (EFS, beta). After the company's application is approved, eligible organizations marked **Internal use** receive the exemption whether the company accepts those terms or leaves them unaccepted.